Claude paid plans are Anthropic's subscriptions for people who chat with Claude. A paid plan gives the subscriber access to Claude on three surfaces: the web, desktop, and mobile. These plans are a different product from the Claude Console, the developer platform that issues API keys, and Claude API usage is billed separately from the subscription.